A retyped copy of a page image comes out corrupt, and a single page can be as long as two million characters. For those reasons, when Claude saves a page that CAISey cited, the file has to be written by a tool working directly from the result of the CAIS tool `render_citation_page`. Reproducing the `image_base64` content by typing it out again is never allowed. Anthropic's Claude for Financial Advisors plugin sets this rule in `providers/cais/cited-pages.md`.